Exponential backoff from 1 second, doubling to a ceiling of 60 seconds, is the retry schedule for temporary server-side failures in the Compliance API. It fits 502, 504 and 529 responses, and 503s other than a handful of exceptions on the local session, delete and Security posture endpoints. For a 500, it applies when the response does not carry `x-should-retry: false`.